One workspace, one resource type: that is the rule when an Anthropic workspace is managed with Terraform. The Anthropic Terraform provider offers two types that act on the very same set of workspaces, so a configuration should pick one per workspace and not use both for it. Those two types are `anthropic_workspace` and `anthropic_beta_workspace`.